# Worked example: an outreach request with nothing to build on

Suppose a seller using the Common Room plugin, a partner-built plugin in Anthropic's knowledge-work-plugins GitHub repository, asks Claude to write an email to a named contact. A request of this kind triggers the plugin's compose-outreach skill. In this example, the Common Room lookup confirms the contact's name and company and returns almost nothing else, and a web search for recent news on the person and the company turns up nothing useful either.

With a usable hook (a signal strong enough to base a message on), the skill would have Claude write three labeled drafts: an email, a call script and a LinkedIn message. Those drafts follow `references/outreach-formats-guide.md`, the skill's reference file, which holds detailed format rules, examples and tone guidelines for each channel.

Here both lookups came back thin, so the skill directs Claude to withhold the drafts. A reply that follows its instructions would list the name and company as the only findings, state that recent activity and public news are missing, and ask the seller a question: is there an earlier conversation to draw on, or a reason to contact this person now?

Two things would be absent from that reply. It would not mention a funding round, a launch or any other signal that neither Common Room nor web search returned, because the skill forbids referencing such signals. It would also leave out the usual offer to enroll the contact in a sequence, the step that sends real outreach on a schedule, since the skill tells Claude not to offer enrollment without a real hook.